Tidying up the wording of a summary before sending it back breaks Claude's on-demand compaction (beta header `compact-2026-09-04`). The `compaction` block is signed and has to be returned unmodified, signature included. Additions count as modifications: a serializer that inserts `citations: null` causes a 400 validation error ending in `Extra inputs are not permitted`. In the Python SDK, a plain `model_dump()` adds such nulls, whereas `to_dict()` or `model_dump(exclude_none=True)` avoids them. An altered `content` or `signature` produces a 400 coded `compaction_content_mismatch` or `compaction_signature_invalid`.